The developers on Nadia's team are attached to their current routines and resist any tool that demands a big switchover. As technical lead, she wants a way to bring in an AI agent without upending how they already work.

According to the FAQ in Anthropic's article on agentic coding, Claude Code integrates with existing development workflows through terminal integration. It can be folded into current practices gradually rather than all at once. The FAQ suggests an order: start with specific tasks like testing or documentation, then expand to complete feature development. Nadia could have the team use Claude Code from the terminal to write tests or documentation first, keep the rest of their process as it is, and move on to full features afterward.